The chief technology officer of a payments startup has three vendor demos booked and no clear yardstick for judging them. He asks how a much bigger company framed the same choice and what it ended up running on the tool it picked.

Anthropic's case study on Mercado Libre, the Latin American e-commerce and financial technology company, offers one example. According to it, Mercado Libre evaluated multiple AI providers with two aims: finding one that could autonomously handle more of its operational burden, and making its engineering team more effective. The company uses Claude Code for its most demanding workloads, which the case study names as codebase migrations, automated code review and test generation. Mercado Libre also uses Claude Code for individual developer productivity, so the tool serves both large engineering jobs and the daily work of single developers.